**Installation settings: four values, three field names**

Installation settings determine who can use an organization-owned plugin in Claude Enterprise. Each setting holds one value:

| Value | Effect for members |
| --- | --- |
| `required` | Installed and cannot be removed |
| `auto_install` | Installed and can be removed |
| `available` | Can be installed on request |
| `not_available` | Hidden |

The Plugins API carries these values in fields named `installation_preference`. On the plugin and marketplace objects, they appear in `organization_installation_preference` and `default_installation_preference`.